Thirty lines of startup code in a containerized subtitle-translation service do nothing but look up the Claude key and server address and pass them along. The Java developer who inherited it wants them gone.

The Anthropic Java SDK does this lookup in one call, `fromEnv()`:

```java
AnthropicClient client = AnthropicOkHttpClient.fromEnv();
```

The client is configured from system properties or environment variables. The API key comes from `anthropic.apiKey` or `ANTHROPIC_API_KEY`, an auth token from `anthropic.authToken` or `ANTHROPIC_AUTH_TOKEN`, and the base URL from `anthropic.baseUrl` or `ANTHROPIC_BASE_URL`. Within each pair, the system property takes precedence. The base URL defaults to `"https://api.anthropic.com"`.

For a credential set outside the code, the environment variable is the right choice over the `-D` flag, because other users of the same computer might be able to read the command line. With no credential at all, the Claude API returns a 401 error.